At a design agency, two administrators edit the same security sign-off moments apart. The nightly job then finds a logged event newer than the sign-off in today's results and drafts a support email.

The Compliance API's daily Security posture check decides whether to send it. When `attestation` is present and the newest `attested`, `changed`, `renewed`, or `cleared` activity is newer than `attested_at`, look for another activity from almost the same time. If one exists, row 12 gives Expected, because such changes can be stored in either order. If none exists, row 13 gives Look into: contact Anthropic support once.

Row 14 also leads to support, once. An `attested`, `changed`, or `renewed` activity's `created_at` equals `attested_at` and `state` is `in_force`, but `status` does not pair with its value. Both Look into rows wait for the next run that reads the organization to repeat them.